Saving a meeting's sound to a file and transcribing it later is too slow for Priya, who builds tools for a newsroom. Editors want the words while the planning call is still running.

The AI Meeting Assistant pattern in the Zoom plugin's Meeting SDK Linux guide (a partner-built plugin in anthropics/knowledge-work-plugins) streams the audio onward as it arrives. A subclass of `IZoomSDKAudioRawDataDelegate`, the interface for receiving raw audio, forwards each buffer of mixed audio to a real-time transcription WebSocket:

```cpp
class AIAssistantAudioDelegate : public IZoomSDKAudioRawDataDelegate {
    WebSocketClient transcription_ws;  // AssemblyAI WebSocket
    AIClient ai_client;                 // Anthropic/OpenAI

    void onMixedAudioRawDataReceived(AudioRawData* data) override {
        transcription_ws.send_audio(data->GetBuffer(), data->GetBufferLen());
    }
};
```

The class has two members. `transcription_ws` is the connection to AssemblyAI and receives the buffer and its length. `ai_client` is a client for Anthropic or OpenAI, which the pattern uses to analyze the resulting transcript.